Assembling a curated dataset from Benchling, whether for deeper analysis or for sharing with other teams, is a typical goal for computational biologists and informatics teams. These groups also want to ask governance questions. Claude supports both needs through the Benchling integration, the connector that lets it search a customer's Benchling experiments, notebooks, and structured records.